The person behind a fantasy-football advisor on Opus 5.5 has not turned on any Claude API betas, yet wants to tell the model how many roster moves remain after a stats lookup.

Without `mid-conversation-system-clear-at-2026-08-21`, the beta that enables self-clearing system messages, the reminder travels in the user message itself. It is a `text` block placed after the `tool_result` blocks of that same message, for example "Roster moves left: 2."

An earlier message may still say "Roster moves left: 3." That copy stays in place, since Opus 5.5 acts on the newest reminder. Removing it would be harmful: under preserved thinking, each `thinking` block is checked against all messages before it, so a deleted reminder invalidates the reasoning that follows. Were the advisor on Sonnet 5.5, this form of reminder should not be added after every tool result either.